**I handle contracts for an organization that applied to host a Claude Corps fellow. My understanding is that a single agreement with Anthropic covers everything. Correct?**

No. Claude Corps host organizations sign agreements with CodePath and Social Finance, the two organizations that join Anthropic in presenting the webinar "Claude Corps Cohort 2: How to Become a Host Organization". Contracts and grants are one of that webinar's topics: it covers what host organizations sign with CodePath and Social Finance, and when they sign it. Both organizations have a featured speaker, Chris Coleman (Chief Product Officer, CodePath) and Jake Edwards (Managing Director, Impact Investments, Social Finance). The webinar is available on demand.